**What values should I put in the beta and version headers when updating a session resource?**

*I'm new to Claude's agent sessions and keep seeing dated strings in headers. Which ones go with the call that updates a resource's token?*

Anthropic's example requests to Update Session Resource (`POST /v1/sessions/{session_id}/resources/{resource_id}`), a Managed Agents beta endpoint, send these three headers:

```
Content-Type: application/json
anthropic-version: 2026-10-21
anthropic-beta: managed-agents-2026-04-01
```

Keep the two dates straight: `2026-10-21` is the value of `anthropic-version`, and `managed-agents-2026-04-01` is the value of `anthropic-beta`. The content type is JSON because the body is a JSON object carrying `authorization_token`. The same three headers appear in the examples for the Claude API at `api.anthropic.com`, for Claude Platform on AWS, and for Google Cloud (Anthropic managed); the URL and authentication differ among them.